**I figured a pinned PAC file in Claude Desktop on 3P guarantees that traffic never bypasses the proxy. If the PAC server is offline, everything just stops, correct?**

No. When the PAC (proxy auto-configuration) script named in `egressProxyPacUrl` cannot be downloaded, the app connects directly, and the agent, the Claude Code engine that runs sessions, gets no proxy. The fallback is silent.

If direct connections are not acceptable in that situation, combine the key with network-layer egress rules. The other pinning key behaves differently: with `egressProxyUrl`, an unreachable proxy makes requests fail, and the app does not fall back to a direct connection. Both keys require Claude Desktop 1.44121.1 or later.